Tomás gets type errors while writing permission changes for an agent at a translation agency. He copied one object for every kind of change, so his folder operation carries a list of rules and his mode switch has no mode.

In the TypeScript Claude Agent SDK, each variant of `PermissionUpdate`, the type for permission-updating operations, has its own fields in addition to `type` and `destination`:

| `type` | Additional fields |
| - | - |
| `addRules`, `replaceRules`, `removeRules` | `rules: PermissionRuleValue[]`, `behavior: PermissionBehavior` |
| `setMode` | `mode: PermissionMode` |
| `addDirectories`, `removeDirectories` | `directories: string[]` |

```typescript
const dropRule: PermissionUpdate = {
  type: "removeRules",
  rules: [{ toolName: "mcp__glossary__lookup" }],
  behavior: "deny",
  destination: "projectSettings",
};

const dropFolder: PermissionUpdate = {
  type: "removeDirectories",
  directories: ["/jobs/archive"],
  destination: "projectSettings",
};
```

Even `removeRules` requires a `behavior` (`"allow"`, `"deny"` or `"ask"`). The directory operations and `setMode` take neither `rules` nor `behavior`.